`create()` and `create_stream()` are both methods on `client.messages()` in the Anthropic Rust SDK, the beta async library for the Claude API, and they differ in what comes back. Awaiting `create()` yields the finished message. Awaiting `create_stream()` yields a stream that returns events as they arrive. The choice isn't free for every request: a reply with a large `max_tokens` value must be streamed, and the SDK returns an error otherwise.

```rust
// Finished message:
let message = client.messages().create(params).await?;
```

```rust
// Events as they arrive:
let mut stream = client.messages().create_stream(params).accumulate().await?;
```